Eleven models and exactly two of them from the Mythos family: that combination identifies one platform's support for classifier refusals, the Messages API responses that carry no answer or a partial one because a safety classifier declined the request. The models are Claude Fable 5.2, Claude Mythos 5.2, Claude Fable 5.1, Claude Mythos 5.1, Claude Fable 5, Claude Opus 5.6, Claude Opus 5.5, Claude Opus 5, Claude Sonnet 5.6, Claude Sonnet 5.5 and Claude Haiku 5.5. The platform where refusals are available on this set is Amazon Bedrock (bedrock-runtime).